**Q: I've run purchasing for years and always used a single demand figure. Why does the inventory-planner skill forecast stockouts on one rate and size orders on another?**

The asymmetry is deliberate, according to the inventory-planner skill in Anthropic's small-business plugin. It uses `stockout_velocity`, the higher of the 7-day and 28-day daily sales rates, for the stockout date, and `sizing_velocity`, the 28-day rate, for the reorder quantity.

The skill gives a separate reason for each choice. Stockout dates should be pessimistic, because being early costs a little carrying cost, while being late costs the sale and sometimes the customer. Reorder quantities should be sober, because sizing 60 days of stock off a one-week spike is, in the skill's words, "how cash gets buried."